Wasted effort becomes more likely when a group of cooperating Claude Code instances is left alone for too long. Three habits counter that: looking at how each teammate is progressing, changing the course of any approach that is failing, and pulling findings together as they arrive. They make up the "monitor and steer" practice for agent teams, an experimental, opt-in Claude Code feature in which teammates are separate instances working under a lead session.